Imagine a Compliance API 429 on a call for a cloud-run session where `retry-after` says `1` and the `anthropic-ratelimit-*` headers still show requests remaining. These values can coexist. The headers are reporting the shared limit, while a separate budget keyed to the parent organization refused the call. The one-second value is only the shortest allowed wait and says nothing about when that budget resets, so a client that is refused again should lengthen its waits exponentially. The budget responsible is the second request budget of the remote session endpoints.